**We're a TypeScript shop. For a Claude Managed Agents agent with dynamic workflows, are the keys camelCase like `defaultConfig`?**

They stay snake_case, as in `default_config` and `permission_policy`. This call creates a `claude-opus-5-6` agent that can start background multi-agent runs, with web tools disabled:

```typescript
const agent = await client.beta.agents.create({
  name: "Contract Reviewer",
  model: "claude-opus-5-6",
  system: "You review contracts. When you're asked to review more than a few contracts, start a workflow run that reads them in parallel and combines the findings. Review one or two contracts yourself, without a run.",
  tools: [{
    type: "agent_toolset_20260401",
    default_config: { permission_policy: { type: "auto" } },
    configs: [{ name: "web_fetch", enabled: false }, { name: "web_search", enabled: false }],
  }],
  multiagent: { type: "multiagent_20261001", workflows: { type: "enabled" } },
});
```

The SDK adds the `managed-agents-2026-04-01` beta header. If your release lacks `BetaManagedAgentsMultiagent20261001Params`, upgrade rather than casting the block. Set a session budget, and note that Amazon Bedrock takes only the `coordinator` type.